# Tenant usage keys in Claude for Government

In Claude for Government, a tenant can hold several organizations. A tenant usage key, a beta feature of the tenant admin portal, is a credential that lets a script call the Analytics API and read usage and estimated cost across those organizations. The figures come back as one total or split by organization.

The key leaves out information about people and their work. It returns no members' names, email addresses, or IDs, and it returns no conversation content, files, or anything users type into Claude.

Its reach depends on the tenant's **Tenant usage keys** setting. While that setting is on, the key can read every organization in the tenant that isn't excluded, and a deactivated organization is as readable as an active one. The key can also read usage from before the setting was turned on.

Each response describes the organizations behind the numbers. The `organizations` list names every organization that the request covers, including those with no usage and those that are excluded, with its `id`, `name`, and `deactivated` status. An entry's `billing_account_id` and `billing_account_name` give the billing account that the organization uses today, and earlier usage may have been billed to a different account. In the data rows, `group.organization_id` identifies the organization, or is `null` when the request doesn't group by organization.

There are two levels of control over access. An administrator rotates a key to replace it or revokes it to stop it. Turning off **Tenant usage keys** for the tenant refuses requests from all of these keys, but it does not revoke them.